**The agent in my Managed Agents session announced a tool call and then nothing happened. Is there a timeout I should wait out, or is it my move?**

It may well be your move. Look at the tool-use event itself. In Claude Managed Agents (beta, header `anthropic-beta: managed-agents-2026-04-01`), an `agent.tool_use`, `agent.mcp_tool_use` or `agent.custom_tool_use` event that carries `"evaluated_permission": "ask"` marks a paused call. That call waits until your client answers it.

The answer is a `user.tool_confirmation` event, POSTed to `/v1/sessions/$SESSION_ID/events`. It names the paused event's `id` in `tool_use_id` and sets `result` to `allow` or `deny`. Check all three event types, because MCP tool calls and custom tool calls pause in the same way. Let a person or your own rule decide, and send `deny` if the run is unattended.